To find out whether a Synthflow voice agent's recent calls ended without resolution, repeated themselves, suffered dropout or carried compliance risks, a Claude user can turn to a skill built for that audit. It goes through the agent's recent calls and checks them against those four categories. The skill is called call-review, and it ships as part of the Synthflow plugin in the Claude plugin marketplace.